The platform team's tool server lives at a web address and rejects requests without an authorization header. Diego, a QA engineer, has to run his evaluation file against it.

With the evaluation harness in Anthropic's mcp-builder skill, an SSE (Server-Sent Events) or Streamable HTTP MCP server must already be running. The `-u` flag gives its URL, and `-H` adds an HTTP header, repeated for each additional header:

```bash
python scripts/evaluation.py \
  -t sse \
  -u https://example.com/mcp \
  -H "Authorization: Bearer token123" \
  -H "X-Custom-Header: value" \
  evaluation.xml
```

For a Streamable HTTP server, `-t http` takes the place of `-t sse`. The URL and token shown are placeholders, so Diego substitutes his team's address and real token after confirming the server is up.